# Planning worksheet, filled in: a weekly dataset built from a repository

An analytics team completed this worksheet before creating a scheduled deployment in Claude Managed Agents (beta header `managed-agents-2026-04-01`). A scheduled deployment creates a session for an agent each time its cron schedule fires.

**What does a run produce?** One dataset of build statistics, which the agent then posts to the team's channel.

**Which event starts it?** `user.define_outcome`, with a drafted starter rubric. Scheduled runs use the same default as sessions: a single deliverable calls for an outcome, whereas a conversational run or one lacking checkable output calls for `user.message`.

**Does posting the dataset change that?** It does not. The dataset remains an artifact that the grader can score, and a run yielding a report, dataset or PR keeps its outcome when it later emails or posts the result.

**Which resources are attached?** A `github_repository` and one `file` holding column definitions.

**Which environment follows?** A cloud environment. Neither resource type works for a deployment that targets a self-hosted environment.

**Are async tools enabled?** Yes. `async_tools: {"type": "enabled"}` should be set on new deployments, and it equips the session of each run with async tools. Because these alter how a client answers calls, the owner of the client code was asked to check it.

**How is the result verified?** The create call returns a deployment object. The team records its `id`, which begins with `depl_`, and looks at `status` (for example `"active"`) and `paused_reason` (for example `null`). Inside `schedule` sit `last_run_at` and `upcoming_runs_at`. The team compares the timestamps in `upcoming_runs_at`, the next fire times, with the intended weekday and hour to confirm that the expression parsed correctly.